A student building a bookstore assistant has no login system yet, so she leaves the question about who the caller is unanswered. `/scaffold-commerce-agent`, the scaffolding command in the commerce-builder Claude Code plugin (GitHub repository anthropics/commerce-agents), has a default for a skipped identity question, in three parts.

First, it uses a fixed development principal, meaning one stand-in identity, bound at session start, with a TODO naming where the real one will come from. Second, the memory-personalization flow stays unindexed until a real principal exists. Third, time follows the server's clock; an answered question would use the user's time zone if requests name times. She sees this default again before any code is written, because the command lists each skipped question's default as an assumption when it plays the plan back.